Samir curates the add-ons that his agency's web developers may install in Claude Code. He finds that some install from unknown catalogs, while one loads an extension for a single run with a command-line flag.

Plugin marketplace control in Claude Code managed settings addresses both habits. A marketplace is a source from which users install plugins, and five keys govern this area:

- `strictKnownMarketplaces` and `blockedMarketplaces` restrict which marketplace sources users can add and install from.
- `disableSideloadFlags` rejects the CLI flags that sideload plugins, agents, and MCP servers for one run.
- `disableCommandPluginSources` blocks `command` plugin sources.
- `pluginSuggestionMarketplaces` is an allowlist of the marketplaces whose plugins can be suggested in the terminal.

Samir uses the first pair against the unknown catalogs and `disableSideloadFlags` against the single-run flag. He delivers them as managed settings, which outrank each developer's local configuration.